Priya runs support automation for a furniture retailer. Her agents kept notes about last year's product line in a shared container, and that line is now discontinued. She wants to retire the container through code, as part of a cleanup script.

The container is a memory store in the Claude API, and the beta API has an operation for archiving one. Priya sends a POST request to this path, with her store's ID in place of the placeholder:

```
POST /v1/memory_stores/{memory_store_id}/archive
```

The point to settle before running the script is that archiving can't be undone. If her list of IDs contains a store for a current product by mistake, she can't take the action back. She therefore reviews the list with her team first and only then lets the script send the requests.